**Questions before a traffic launch on Claude Platform on AWS**

**Can I raise Claude rate limits through AWS quotas?**
No. Anthropic handles rate limits for Claude Platform on AWS itself, outside AWS quota systems. A new organization is placed on the Start tier.

**Can traffic grow as fast as I like within the tier's limits?**
Ramp limits also apply. They cap the speed at which your organization's token usage on a model can increase.

**What does a higher tier change?**
Each usage tier is a fixed pairing of rate limits and a monthly spend cap, and both go up together. A history of paid AWS Marketplace invoices can move you up automatically.

**The badge says Custom tier. Do we have special terms?**
The badge tells you nothing about that. The Claude Console **Rate limits** page displays **Custom tier** for all Claude Platform on AWS organizations.

**What happens if launch traffic exhausts the cap?**
Start, Build, and Scale each have a monthly cap. Once calendar-month usage reaches it, API requests return HTTP 429. Retries fail until 00:00 UTC on the first of the next month, unless you reach a higher tier sooner.

**What should I prepare for the Request higher limits form?**
List the models, then estimate peak input and output tokens per minute, which apply to each chosen model. Daily totals are the wrong figure. Omit cache reads from **Input**, since most models don't count them toward input-token limits. Add your use case and reason, mentioning model-specific numbers or a higher tier or cap there. Finish with expected monthly spend in whole US dollars and one contact email. Rough numbers are fine.